**Changing how Claude Code shows the time**

Someone who wants the turn-end clock and the transcript-view timestamps in Claude Code shown as 24-hour UTC can set that up from version 2.1.257 onward. The other choices are 12-hour, 24-hour, and a strftime pattern for a custom format. That release added two settings for the purpose: "Time format", whose key is `timeFormat`, and `timeZone`.